**A hobbyist coder wonders which guidance applies**

Tomasz teaches high school chemistry and spends weekends building a quiz website. He subscribes to Claude Pro and uses Claude Code from that same account. Since he is writing software, he assumes that he counts as a business or developer customer, and he starts reading Anthropic's Privacy Center articles for commercial products.

He is reading the wrong set. Anthropic's Privacy Center classifies Claude Free, Pro and Max as consumer products, and when accounts from those plans use Claude Code, that use falls under the consumer product guidance as well. His Claude Pro chats and his Claude Code sessions are therefore both covered by the consumer articles. The commercial articles are about products such as Claude for Work and the Anthropic API. Tomasz should follow the link to the consumer guidance, which would apply equally if he were on Claude Free or Max.